**Which command or skill to use: a guide to Claude Code 2.1.290 additions**

Claude Code is Anthropic's agentic coding tool. Version 2.1.290 added or improved several entry points, and the right one depends on what you have in hand.

```
claude attach <name>
claude logs <name>
/claude-api managed-agents-onboard <url>
/claude-api managed-agents-onboard <quickstart-name>
```

**If you know roughly what a session is called but not its id,** use `claude attach <name>` or `claude logs <name>`. Both accept part of the session's name as a substitute for the id.

**If you have a page that describes a Managed Agents pattern,** pass its address to `/claude-api managed-agents-onboard <url>`. Claude Code sets up the pattern from that page as `ant apply` files.

**If you want a ready-made template from the Console,** pass a quickstart name to the same command. The form `/claude-api managed-agents-onboard <quickstart-name>` builds the Console quickstart template with the `ant` CLI, and `deep-researcher` is one such name. The two onboarding forms therefore differ in their starting point: one begins from a page's description, and the other from a named template.

**If you made a mod and someone else should install it,** rely on the built-in `plugin-authoring` skill. A mod is an extension that registers hooks in Claude Code. After the 2.1.290 improvement to this skill, Claude supplies the single command that the other person runs to install the mod, and it puts the command in a README's install section.